An interactive artifact is the deliverable of the Create phase in Claude Academy's portfolio performance review workflow. After Claude has retrieved the holdings data and analyzed it, the user gives a prompt that starts with "Create an interactive artifact" and then lists what it should show. The result serves as an interactive dashboard for the portfolio review, suitable for internal review or client reporting.